**Every analytics API I've used returns rows by date. Why does the first row of my Claude usage report land on a Thursday in the middle of the week?**

That row had the biggest value in your range. The Usage and Cost Analytics API (beta) treats results as a ranking: it takes the metric named in `order_by`, compares rows across the entire date range, and puts the largest at the top. On the usage endpoint that metric defaults to `total_tokens`, and on the cost endpoint to `amount`. Passing `order=asc` flips the ranking so the smallest comes first, which still isn't chronological.

For rows that follow the clock, send two parameters together, a bucket size and a time sort:

```text
time_bucket_width=1d&order_by=time
```